`stat` is the name that the Model Context Protocol (MCP) Filesystems Working Group charter gives to a planned metadata read for Resources. For one URI, it would answer whether the resource exists, its size and when it was last modified, without fetching the body. The same charter item, write and metadata operations, plans to define create, update and delete for Resources. The group intends to define all four in one or more Extensions Track SEPs (MCP proposals).